Arjun, a contracts administrator at a logistics company, is about to have Claude enter new carriers into the company's supplier website. The site sits behind a sign-in page, and he wonders how Claude gets past it.

The answer is that Arjun signs in himself first. When Cowork, a workspace in Claude, does browser work, it uses Claude in Chrome, and Claude works within the user's authenticated session, meaning the browser session in which the user is already logged in. So before starting the Cowork task, Arjun opens Chrome and logs into the procurement portal. He also makes sure that Claude in Chrome is installed, turned on under Settings > Connectors, and selected from the Connectors menu in the session. Claude then fills the intake forms using his logged-in session.